**Will a helper's own checks run however it is started?**

Jonas, a freelance web developer, wrote a reviewer for Claude Code whose file includes a lint step after edits. Sometimes Claude calls the reviewer, sometimes he calls it by name, and today he wants it to drive the entire session. He asks whether the lint step follows along.

It does. The step is a frontmatter hook, a hook defined directly in a subagent's markdown file. Claude Code fires frontmatter hooks when the agent is spawned as a subagent through the Agent tool or an @-mention, and also when the agent runs as the main session via `--agent` or the `agent` setting. In the main-session case they run alongside any hooks defined in `settings.json`.

One condition applies to project-level subagents: Jonas must accept the workspace trust dialog for the folder containing the agent file, or Claude Code skips the frontmatter hooks.